`POST /v1/messages/batches/{message_batch_id}/cancel` is the Cancel a Message Batch endpoint of the Claude API. It takes one path parameter, `message_batch_id`, a string holding the ID of the Message Batch to cancel. For a batch whose ID is `msgbatch_013Zva2CMHLNnXjNJJKqJ2EF`, the request line reads:

```
POST /v1/messages/batches/msgbatch_013Zva2CMHLNnXjNJJKqJ2EF/cancel
```

The call initiates cancellation of that batch and returns a `MessageBatch` object.